# Decision Guide: When a Claude API Latency Search Stops, and What Still Runs

A measured latency search tests many speed changes (levers) to a Claude API workload against an eval, under an approved budget. Part of that budget is held back at the start for the final re-run. Four conditions end the search, and they differ in what follows.

| Condition | Do the closing stages run? |
|---|---|
| The plan is complete: every lever has a measurement, and the sweep of model, effort and thinking and the combinations have run | Yes |
| The latency target has been reached | Yes |
| Money or time has fallen to the amount held back | Yes |
| The search is called off | No; nothing more is billed, and what stands is reported |

The closing stages span everything from choosing the two results through the final re-run. The two results are the fastest eligible configuration at no more than today's cost per task and the fastest eligible one within the cost limit.

**What does an early ending do to the labels?** A result needs three full passes over the eval, as does the baseline (the current setup). The final re-run and the passes that remove each kept change both count toward that total. Anything short of three makes the result provisional, and other configurations measured once are marked indicative.

**What must the report contain regardless?** Whichever condition applied, it names the levers that were never tried, the configurations that were never run and the combinations that were never crossed. Each entry carries an expected size and what testing it would cost.

**What if nothing beat the current setup?** When the baseline turns out to be both results, the finding is stated as "no changes recommended".